# Review notes: moving a deployment script out of Claude Code cloud sessions

**The change under review.** A script that runs a Managed Agents deployment with a Claude Console API key used to run in an Anthropic-hosted Claude Code cloud session with **Limited** network access. The author moved it to CI after seeing an error that began:

```text
Requests sent from a sandbox with restricted network access
```

**Comment 1: the diagnosis is right.** Starting the week of December 14, 2026, Anthropic-hosted sessions with **None** or **Limited** access fail some Claude API calls that use another organization's credential. Our Console key qualifies, since the session runs in our claude.ai organization. The same block has other signatures: a Managed Agents error starting with `The organization that sent this request is not allowed from this sandbox`, HTTP 404 on file uploads and downloads, and, for most calls with an API key, HTTP 403 with `Access restricted by network policy. Contact IT Administrator.`

**Comment 2: moving was the correct fix.** Allowing our Console organization on the **Capabilities** page wouldn't be enough for this script. Many requests that create or change Managed Agents resources, such as running a deployment or sending session events, fail whichever organizations are allowed.

**Comment 3: cleanup is missing (changes requested).** Sessions can go on using the key wherever a copy remains. Please remove it from:

- the cloud environment's variables and its setup script, the script that runs before Claude starts working; ours is a shared environment, so ask an Owner
- the prompts of our cloud scheduled tasks
- the `.env` files and repositories that sessions use